**Q: My shell still exports an old `ANTHROPIC_API_KEY`. Surely a fresh `ant auth login` takes priority because it's newer?**

It does not. The Claude SDK and Anthropic's `ant` CLI use the credentials from `ant auth login` automatically only when `ANTHROPIC_API_KEY` is not set. While that variable is present, the automatic use of your sign-in does not apply, however recently you logged in.

To run your Claude Managed Agents (beta) code on the browser sign-in, clear the variable in the shell where the code runs:

```bash
unset ANTHROPIC_API_KEY
```

With the variable gone, both the SDK and the CLI pick up the signed-in credentials on their own. Remove the old export line as well, or new shells will set the key again.